A delivery manager hears complaints that the new sign-off checkpoints on Claude's actions are slowing releases, while the operations lead says they prevent bad changes. Both want evidence.

Anthropic's AI-native SDLC playbook (August 21, 2026) measures approval-gate hooks, scripts that run before Claude acts and can allow, ask or block, with one indicator for each concern.

The leading indicator is time spent waiting on each approval gate. That wait is visible per gate because every hook decision is written to the OpenTelemetry export with a timestamp and an allow or block verdict. The delivery manager can see from it which gate holds work up.

The lagging indicator is gate violations reaching production, compared before and after hooks were introduced and taken from the incident tracker. That comparison addresses the operations lead's claim.